**Q: Coming back to a side project that calls `claude-sonnet-4-5-20250929` on the Claude API. Can I leave that line as it is?**

Change it. Claude Sonnet 4.5 is retired on Anthropic-operated platforms, and the suggested model to move to is Claude Sonnet 5.6, whose ID is `claude-sonnet-5-6`. The retirement date for Sonnet 4.5 is Nov 30, 2026, which holds for the Claude API, Claude Platform on AWS, Claude Models on Google Cloud (Anthropic managed) and Microsoft Foundry.

There is an exception elsewhere: Amazon Bedrock's `bedrock-runtime` still serves Claude Sonnet 4.5, since Amazon Bedrock and Claude Models on Google Cloud (Google managed) set their own schedules. That exception doesn't cover your project, because it calls the Claude API, so replace the model string with `claude-sonnet-5-6`.